No call to the Claude Tag API, the beta offered only to Claude Enterprise organizations, can report whether manual edits are restricted or flip that restriction. Checking it, turning it on and turning it off all happen in one place: an organization owner opens Claude Tag's **Slack** page in claude.ai, goes to the **Advanced** tab (https://claude.ai/admin-settings/claude-tag/channels/slack?scopeTab=advanced), and finds the setting labeled **API / Terraform read-only mode**. That label is the control for Claude Tag read-only mode.